After finishing several agent tutorials with only her Anthropic key, a backend developer wants to try the examples that involve GitHub. She asks which ones need a second credential and how much access it must grant.

Three parts of the Claude Managed Agents cookbooks (anthropics/claude-cookbooks, `managed_agents` directory) need `GITHUB_TOKEN` set in addition to `ANTHROPIC_API_KEY`:

- the orchestrate-to-PR sidebar in `CMA_orchestrate_issue_to_pr.ipynb`, which swaps the file mount for a `github_repository` resource against a real repo;
- the vault-backed MCP example in `CMA_operate_in_production.ipynb`, where vaults hold per-end-user credentials;
- `CMA_use_skills_from_a_repo.ipynb`, which discovers Skills from a mounted repository's root `.claude/skills/`.

The token can be narrow. A fine-grained personal access token (PAT) with public-repo read access is enough. In the issue-to-PR notebook, the requirement covers the sidebar, while the main flow runs through a mock `gh` CLI.